In one Slack workspace of a wind farm maintenance contractor, unapproved channels still get answers from Claude, a day after an owner switched off the organization default, **Enable Claude Tag in Slack**. The other workspaces went quiet.

A workspace or channel can store its own `enabled: true`, and a workspace's setting applies in every channel that doesn't set its own. Restricting Claude Tag therefore ends with an audit of every channel and workspace, clearing `enabled` on each workspace and unapproved channel that stores `true`. With the Claude Tag API (beta, Claude Enterprise organizations only) and the Python SDK, `None` clears the value:

```python
client = anthropic.Anthropic()

workspace = client.beta.organization.claude_tag.slack_workspaces.update(
    "slws_011CZkZnWa7xPc3uJfZe5LgT",
    settings={"enabled": None},
)
```

Unapproved channels are cleared the same way through `slack_channels.update` and their `slch_` IDs. Clearing affects channels in use, so confirm first that every approved channel has Claude turned on.